**Counting past thinking in a cost estimate**

When estimating what a long conversation will cost on the Claude API, a developer has to know whether thinking from previous turns is charged as input. The answer depends on the model. With Claude Sonnet 4.6, Claude Opus 4.6 or any later model it is: those blocks remain in the context and count as billed input. With Claude Haiku 4.5 they are removed. Anyone who changes models while migrating to adaptive thinking should check this default handling of earlier thinking blocks.